Arjun wants to score what his Claude app tells real users about bicycle parts, but his test script compares each reply with a stored correct answer, and real requests come with none. Writing one for each request every night isn't practical.

An LLM judge fits this job. It is a second model that scores each answer against a rubric, a set of written rules. The judge uses only three things: the input, Claude's answer, and the rubric. It therefore doesn't need expected answers, which live traffic lacks. Arjun writes the rubric, pulls his nightly sample of live requests, and has the judge grade each answer in it.

The judge doesn't remove him from the process. He should still read a few answers himself now and then, because a judge needs checking by a person too.